`TUNNEL_DOMAIN` and `TUNNEL_TOKEN` are the environment variables that hold a tunnel's Domain and Token in the Claude Platform MCP tunnels quickstart (research preview). Both values are copied from the **Connection** section of the tunnel in the Claude Console. The Domain looks like `abcd1234.tunnel.anthropic.com`, and the Token appears after a click on the eye icon. On macOS or Linux they are exported like this:

```bash
export TUNNEL_DOMAIN=YOUR_TUNNEL_DOMAIN_HERE
export TUNNEL_TOKEN='eyJ...'
```